**`coworkEgressAllowedHosts` in a Claude apps gateway configuration**

`coworkEgressAllowedHosts` is the earlier name of `allowedEgressHosts`, the egress allowlist of Claude Desktop on third-party (3P). A Claude apps gateway doesn't start if its configuration puts `$packageManagers` or object entries, such as `{ "host": "*", "tools": ["WebFetch"] }`, under the earlier name. Under `allowedEgressHosts`, the gateway starts with a warning and passes the entries on. Claude Desktop versions before 19.28495.0 ignore the newer name, however, and treat the list as unset: sandbox shell commands and Web Fetch in the Claude tab reach no host, and nothing limits which sites Claude opens in the built-in browser.